When an e-learning company retires a course, an offboarding script deletes the matching Claude project through the API and then downloads the project's sessions for the course archive. The download step returns nothing.

The order is backward. For a project in the new projects experience, deletion through the Compliance API (available to Claude Enterprise organizations) also deletes the project's remote sessions. The same loss follows when a user deletes the project: the sessions of its conversation and its threads are deleted with it. A deleted session no longer appears in the remote session endpoints, and its transcript cannot be recovered through the Compliance API. Fetch each transcript from `/v1/compliance/apps/sessions/remote/{session_id}/messages` first, paging until `next_page` is `null`, and delete afterward. Regular exports cover projects that users delete themselves.